How Zoom developer workflows from `partner-built/zoom-plugin` in anthropics/knowledge-work-plugins get used depends on the ecosystem. Outside Claude Code, the main thing to reuse is the `skills/` tree. Within Claude Code, the package is meant to be installed or loaded as a plugin. Both recommendations come from the usage notes in the Zoom Plugin's `AGENTS.md`.